**When Claude can't finish its workspace check in a Grid-shared Slack channel**

Claude verifies a sender's workspace before acting in a Slack channel shared across Enterprise Grid workspaces, and sometimes that check doesn't complete. Trying again is the first step. Repeated failures call for a look at the installation: where the Claude app isn't installed for the whole Slack organization, ask a Slack Org Owner or Org Admin to install it across the Grid. Claude Tag reports the incomplete check with a notice that begins "Claude couldn't check your Slack workspace right now".